**Q: I run an early-stage research group and spend half my week reading papers and checking who is trialing what. Which research tasks is the Amass Connector meant for?**

The Amass Connector's listing in the Claude marketplace names several research and discovery workflows that it can power. Scientific literature reviews are on the list, as is drug and target discovery. Clinical trial landscape analysis matches your habit of checking who is trialing what. Gene, target and biomarker exploration is named as well. Amass introduces these with the phrase "workflows such as," so they are examples and not a closed list, and the same list goes on to regulatory, patent and due diligence work.